**Q: New Agent Skill is written. What do I watch for on the first test runs?**

Load the Skill into a fresh Claude instance, called "Claude B", and give it related use cases. It is separate from "Claude A", the instance that helped you write the Skill. While Claude B works, check three things:

- Does it find the right information?
- Does it apply the rules correctly?
- Does it handle the task successfully?

When Claude B struggles or misses something, take the details back to Claude A. Be specific about the failure, as in: "When Claude used this Skill, it forgot to filter by date for Q4. Should we add a section about date filtering patterns?"